**`findMotifsGenome.pl` in the scvi-tools skill's PeakVI reference**

`findMotifsGenome.pl` is the HOMER command that the PeakVI reference of the scvi-tools skill, part of Anthropic's bio-research plugin, gives for motif analysis of significant scATAC-seq peaks. It is run after those peaks have been exported to a BED file named `significant_peaks.bed`. The arguments are that file, the genome `hg38`, the output directory `motif_output/`, and the option `-size 200`.

```
findMotifsGenome.pl significant_peaks.bed hg38 motif_output/ -size 200
```